A board-game café runs a rules helper on tablets at each table, and players want a quick ruling mid-turn. The developer lowered the effort parameter for Claude Opus 5, expecting shorter replies, yet the answers on screen were about as long as before.

The setting is doing its job; it is just a different job. On Claude Opus 5, the effort parameter controls how much the model thinks, not how much it says. Reducing it can shrink the volume of thinking without reliably shortening the visible response. Length is controlled through the prompt, so the developer should ask for brevity in words, for example:

```text
Keep responses focused, brief, and concise.
```

`low` and `medium` effort remain the primary control for token cost and response time wherever quality holds, but they are not a dependable way to trim the text that players read.